**A connector entry shows `connected: true` but `enabledInChat: false`. For the estate-and-tax-brief skill, I'd guess `enabledInChat` is the field that counts. Is it?**

It is. When `ListConnectors` returns entries, the estate-and-tax-brief skill in Anthropic's Claude for Financial Advisors plugin tells Claude to read `enabledInChat`, not `connected`. The combination you describe means the connector is authenticated but switched off for this chat. Claude is told to let the advisor know they can enable it in that chat, and not to report the system as unconnected. A related rule covers incomplete entries: where `connected` is missing or `null`, the status is unknown, and Claude shouldn't treat it as disconnected.